# Code review: a remote connector entry for Claude Desktop on 3P

An administrator proposed these fields for a remote server in `managedMcpServers`, the list of managed MCP servers. The connection fields are omitted from the excerpt.

```json
{
  "name": "research",
  "toolTimeoutSec": 5400,
  "icon": "https://intranet.example.com/research.png",
  "defaultState": "off",
  "replacesBuiltinTools": { "WebFetch": "read_page" }
}
```

**`toolTimeoutSec`: change.** The allowed range is whole numbers from 5 to 3600 seconds, and the app ignores 5400. A valid number would replace `mcpToolTimeoutSec` as the longest wait for one tool call to this server. If the general MCP tool call timeout is fine, leave the field empty.

**`icon`: change.** The field expects the image itself, PNG or JPEG, as a base64 `data:` URI of 4,096 characters or fewer. Shrink it to a PNG of 48 by 48 pixels or less. Size matters on Windows, where Group Policy fits the whole server list into one value of at most 65,535 characters.

**`defaultState`: clarify the intent.** The author's comment says this "blocks" the connector. It does not. The values `on` and `off` (unset means `on`) only set where each person starts, and any user can switch the connector on. Withholding it takes removing the entry or blocking its tools with `toolPolicy`.

**`replacesBuiltinTools`: verify.** Claude's web fetch will now get every page through `read_page`. Confirm that this tool returns page text and accepts an argument named `url`. Confirm also that no other entry sets `replacesBuiltinTools`, since a second one turns web fetch off. `allowedEgressHosts` and the sandbox will not constrain what this server reaches. Combined with `off`, people who leave the connector off will have no web fetch.